"Untouched by Anthropic systems this month" reads the draft status line for an astronomy-club newsletter assistant on the Claude Messages API. Its developer chose the wording after a query for staff views of her content returned zero rows.

The query reads Access Transparency, the Claude Platform feature for eligible customers that logs human views of covered content as `anthropic_access` activities in the Compliance API Activity Feed. An empty result says nothing about machines. Model serving, safety classifiers and abuse-detection pipelines process content as part of normal operation, and none of them generates `anthropic_access` events.

A truthful status line would say that no human views of covered content were recorded. If she also wants the one automated trace that Access Transparency does show, she adds `cmek_preserve` to the query, because preservation initiated by automated processing generates that event.